**An old automation script stops working after an update**

Renata maintains a nightly job that drives Claude from code. She wrote it in mid-2025 against what was then called the Claude Code SDK. After a Claude Code update, the entrypoint her script relied on was gone.

Two releases explain what happened. Claude Code 2.0.0 (September 29, 2025) renamed the Claude Code SDK to the Claude Agent SDK. Claude Code 2.0.25 (October 21, 2025) then removed the legacy SDK entrypoint and asked developers to migrate to `@anthropic-ai/claude-agent-sdk` for future SDK updates.

Renata's fix is to move her job to `@anthropic-ai/claude-agent-sdk`, the package of the Claude Agent SDK. The migration guide named in that release is at https://platform.claude.com/docs/en/agent-sdk/migration-guide. Running `claude --version` tells her whether her installation is at 2.0.25 or later.